A Pine Labs merchant who wants to ask an ordinary-language question about an order, a transaction, a settlement, a subscription or a success rate, instead of moving from one dashboard to another, can link the merchant account to Claude. Developers can get help with a Pine Labs integration through the same link. The plugin that provides this connection, found in the Claude marketplace, is called Pine Labs Payments Assistant.